Sofia, a data engineer, often changes models in Claude Code and normally drops to a smaller one for routine chores. She is about to launch a job across her whole pipeline repository, with easy file-listing steps and one hard analysis step, and she wants to avoid paying for top-tier reasoning everywhere.

Her job is a dynamic workflow, a script Claude writes to coordinate many subagents. Agents run on the session's model when nothing else assigns one, so she has two ways to control model cost. First, she checks `/model` before the large run to see which model the session is using. Second, when she describes the task, she asks Claude to use a smaller model for stages that don't need the strongest one, for example: "Use a smaller model for the file-listing stage."